An operations manager at a property company judges his team's AI use by a single measure, hours saved. A colleague has told him that speed alone is a thin standard, and he wants a fuller set of criteria for the next team review.

The idea of AI Fluency, taught in the Claude Academy course "AI Fluency: Framework & Foundations", supplies one. According to its lesson "Why do we need AI Fluency?", the aim is to interact with AI systems in ways that are effective, efficient, ethical and safe. Efficiency, the quality he already tracks, is one of the four. He could add the other three as review headings and ask whether the team's AI work is also effective, ethical and safe. The lesson ties these qualities to developing practical skills, knowledge, insights and values.